**Do I end up with anything usable after the Claude Academy course for scientists?**

*Three hours is real time for me. Will I have something to keep, or only notes?*

You build three things in AI Fluency for Scientists (beta) on Claude Academy:

- **A workspace** in which Claude already knows your research, so you no longer have to explain it each time.
- **An agent** that looks for new papers in your field and gives you a report every week.
- **A benchmark of five tasks.** A benchmark is a standard test for AI models, and yours shows whether a new model is better at your work.

All three are built around your own research, field and tasks.